Among the tasks of the Claude for commerce merchant agent, which supports store operators in the open-source blueprint, is a daily digest of what needs attention, including low stock, slow movers, and order exceptions. The agent improves listing content and fixes catalog data using material that the operator supplies. It drafts marketing campaigns with audiences, placements, and budget. For price changes and promotions, it makes recommendations that stay within the store's guardrails and come with a margin preview.